Every translated screen of Kenji's accounting app renders one product term differently, and the tone drifts between formal and casual. As the technical writer, he wants fixed wording for key terms and standing guidance on style.

General Translation, the AI localization platform his team uses, has context that guides translations: glossaries, term translations and custom instructions. Through the General Translation connector, Claude can build and edit that context. Kenji can ask Claude to add the product term to a glossary, set its translation, and write a custom instruction about tone.

The related tools in the connector include `create_context_group`, `assign_context_group`, `generate_project_context`, `import_context_content` and `export_context_content`. There are also tools for removing entries, such as `delete_context_glossary_entry` and `delete_context_custom_prompt`.